`image_base64` is the field in a `render_citation_page` result that holds a cited page as a JPEG, and the CAIS rules of Anthropic's Claude for Financial Advisors plugin tell Claude never to retype it. Two reasons are given: a retyped copy comes out corrupt, and a page can run to two million characters. Claude may save a cited page only with a tool that writes the file from the result itself.